**`UpdateAWhiteboardShareSetting`**

`UpdateAWhiteboardShareSetting` is the operation ID of the Zoom Whiteboard API call that updates a whiteboard's share setting. It uses the `PATCH` method, and the whiteboard is identified by the `{whiteboardId}` path parameter. In the Whiteboard reference of the Zoom plugin for Claude, it is the only operation under the Settings tag.

```
PATCH /whiteboards/{whiteboardId}/share_setting
```